**Briefing: the SAP MDK Server plugin**

SAP MDK Server is a plugin listed in the Claude marketplace, at claude.com/marketplace/plugins/sap-mdk-server. Two abbreviations explain what it is. MDK stands for Mobile Development Kit, the SAP kit whose applications the plugin works on. MCP stands for Model Context Protocol, and the plugin takes the form of an MCP server. The listing's one-line summary joins the two: "Model Context Protocol (MCP) server for AI-assisted development of MDK applications."

Developers are the intended users, and the plugin's stated purpose covers both new and existing work: building MDK applications and modifying them, in each case with AI assistance.

The listing names four areas that this assistance covers:

- schema lookups
- action validation
- rule editing
- project scaffolding

Beyond the description, the marketplace page for SAP MDK Server offers an install option and a "View source" link to the plugin's source. When the listing was captured, it showed 765 installs.